**Archiving a Workspace from the shell with an Anthropic API key**

With a Workspace ID stored in `$WORKSPACE_ID` and an API key stored in `$ANTHROPIC_API_KEY`, one curl command archives the Workspace:

```bash
curl https://api.anthropic.com/v1/organizations/workspaces/$WORKSPACE_ID/archive \
    -X POST \
    -H 'Content-Length: 0' \
    -H 'anthropic-version: 2026-10-21' \
    -H "Authorization: Bearer $ANTHROPIC_API_KEY"
```

The request carries no payload, which the header `Content-Length: 0` declares, and the key follows the word `Bearer` in the `Authorization` header. This empty POST reaches the Claude API's Archive Workspace endpoint.